**Decision guide: skill, plugin or organization instructions?**

Claude Enterprise offers several ways to customize how Claude works. The right one depends on what needs to be reused and when it should apply.

**A workflow should run the same way every time: build a skill.** A skill is a folder of instructions, scripts and resources that Claude loads when a task calls for it. It spares the team from re-explaining its conventions in every conversation. Three typical cases are:

- a first-pass contract reviewer that the legal team runs against its own playbook
- a summary formatter that writes in the organization's voice
- an incident postmortem in the organization's template

**A whole toolkit should install in one step: use a plugin.** A plugin packages skills together with other components, such as connectors and sub-agents. It isn't a way to grant access, because a member gains no connector or capability from a plugin beyond what their groups already include. Plugins need no separate rulebook either. The governance posture, meaning the organization's rule for who may create, share and scale customizations, covers skills and plugins alike.

**Claude should know or do something in every session: write organization instructions.** This block of always-on guidance is included in members' conversations on the surfaces that support it. It suits facts that stand, such as who the organization is and how it's structured. It also suits instructions that stand, such as the tone for customer-facing writing or citing the source document whenever Claude quotes internal material.

As a test, compare two requests. "Produce our postmortems in our template" describes a task-specific workflow, which points to a skill. "Always cite the document when quoting internal material" is a rule for every session, which points to organization instructions.